**I turned Chat and Cowork unified off for two of our custom roles back in October. That sticks, right?**

Not necessarily. Chat and Cowork unified is the admin setting for the new unified Claude experience on Enterprise plans, and what happens depends on the organization-level setting. If no admin has turned it on or off for your organization, so that it's still on by default, then on December 8, 2026 it turns on for every custom role that has both Chat and code execution selected. That includes roles where an admin switched it off, like your two. You can turn it off again by role after that date. If an admin has explicitly turned the setting on or off for the organization, the December 8 change doesn't apply to you.